**Is plugin sharing in Claude off until an admin enables it?**

That depends on the kind of sharing and the kind of organization. Sharing plugins with specific people is on by default for Claude Team plans, and also for Enterprise organizations that haven't changed the setting. HIPAA-ready organizations are the exception, with sharing to specific people off by default. Sharing with groups, which is an Enterprise plan feature, is off by default.

Owners and Primary Owners can change either one at Organization settings > Plugins & skills, on the "Policy" tab, using the Skill sharing and Share with groups toggles.